`whiteboard:read:whiteboard`, `whiteboard:delete:whiteboard` and `whiteboard:read:list_whiteboards` are the granular OAuth scopes for getting, deleting and listing Zoom whiteboards, and each also has an `:admin` variant. This comes from the Zoom plugin's granular scopes reference in Anthropic's knowledge-work-plugins repository. The other two Whiteboard Document endpoints have a single scope apiece: creating a whiteboard is listed only with `whiteboard:write:whiteboard`, and updating its basic information only with `whiteboard:update:whiteboard:admin`.